**We have dozens of plugin repos on our internal GitHub Enterprise server. Must I list each one in Claude Code's allowlist?**

No. Add a `hostPattern` entry to the managed-only `strictKnownMarketplaces` setting. It allows every marketplace on an internal GitHub Enterprise or GitLab server without naming each repository:

```json
{
  "strictKnownMarketplaces": [
    { "source": "hostPattern", "hostPattern": "^github\\.example\\.com$" }
  ]
}
```

The required `hostPattern` field is a regex, and Claude Code matches it anywhere in the marketplace host. An unanchored pattern therefore also accepts any longer hostname that contains your text. Anchor it with `^` and `$`, as above, to match the whole host.